**Where Claude Haiku 4.5 was removed and where it stayed: a comparison as of Oct 29, 2026**

Anthropic's changelog entry of Oct 29, 2026 announced that Claude Haiku 5.5 had replaced Claude Haiku 4.5 in Claude's model selector, the menu for choosing a model. The removal took effect that day and was limited to particular plans and products. The table sorts the places Anthropic named into two groups.

| Place | Status of Haiku 4.5 on Oct 29, 2026 |
|---|---|
| Chat on Free, Pro, or Max | Removed from the model selector |
| Claude Cowork on Free, Pro, or Max | Removed from the model selector |
| Claude Design on Free, Pro, or Max | Removed from the model selector |
| Claude Code | Still available |
| Team and Enterprise plans | Still available |
| Claude Platform API | Still available |

The top three rows share a condition: they concern the individual plans, namely Free, Pro, and Max. For those rows the removal also covered Claude Desktop and Claude Mobile.

The bottom three rows mix two kinds of exception. One is defined by plan, since Anthropic said Haiku 4.5 remained available on Team and Enterprise. The other two are defined by product, since the company listed Claude Code and the Claude Platform API as places that still offered the model. In Anthropic's words, "Haiku 4.5 is still available in Claude Code, on Team and Enterprise plans, and on the Claude Platform API."